**Disabling values for the memory sync interval**

The `EnvironmentWorker` sync interval option doubles as an off switch in Claude Managed Agents (beta) self-hosted sandboxes. `memory_sync_interval=None` in Python, `memorySyncIntervalMs: null` in TypeScript, or a negative `MemorySyncInterval` in Go disables memory support entirely. The worker then neither downloads nor syncs stores. A session with attached stores still runs, but without them, while its system prompt goes on describing them. Reserve this setting for workers whose sessions never attach memory stores.